A novel-editing tool lets writers paste whole chapters into a chat. To gauge how large each request is, the developer divides the character count by a guessed constant, and he would like a real number before anything is sent.

Token counting on the Claude API provides that number. In the Python SDK, `client.messages.count_tokens(...)` takes the `model`, `messages` and `system` of the planned request, and the response's `input_tokens` field holds the count. He can use it in place of the guess, for instance to estimate input cost ahead of the call:

```python
import anthropic

client = anthropic.Anthropic()
system = "You are a fiction editor."
messages = [{"role": "user", "content": chapter_text}]

count_response = client.messages.count_tokens(
    model="claude-opus-5-6",
    messages=messages,
    system=system
)
print(count_response.input_tokens)
```